Writing an internal admin tool, Hana wants to edit the set of access that Claude has in her newsroom's fact-checking Slack channel. Her first draft puts the human-readable label "Fact Desk" into the request URL, and a reviewer asks whether that is the right value.

It isn't. The set of access is a Claude Tag Bundle, and the Update Bundle endpoint in the Claude API's beta Claude Tag organization API addresses a Bundle by identifier:

```
POST /v1/organizations/claude_tag/bundles/{bundle_id}
```

The `bundle_id` path parameter is a string, the Bundle's identifier, and it starts with `capp_`. "Fact Desk" is the `display_name`, which another Bundle can share. Hana stores the `capp_` identifier in her tool's configuration and adds a check that rejects any value lacking that prefix before the request is sent.